Claude Desktop v1.52386.0 (2026-09-10) changed what Cowork did on Windows PCs where a Windows update released September 8, 2026 kept Claude's workspace from reaching the user's files. The app began naming that update as the cause instead of deleting and reinstalling the workspace. The change did not fix the underlying problem, and the workspace still could not reach files on those PCs.